**Typed `/plugin marketplace` in Claude Code and nothing happened. Is it broken?**

It's working as designed: alone, `/plugin marketplace` (alias `market`) has no visible effect in an interactive terminal session. Follow it with one of four subcommands.

`add [source]` adds the source you give and reports the outcome, or opens the **Add marketplace** input if you give none. `list` prints your marketplace names inline. `update [name]` and `remove [name]` both open the **Marketplaces** tab, and with a name they refresh or remove that marketplace there. `rm` works in place of `remove`. Removing a marketplace from the last scope declaring it uninstalls its plugins.